Launch Radar, the Claude Managed Agent template in anthropics/claude-for-legal that triages upcoming product launches, comes with a warning in its README: the triage is a routing decision, not a legal review. "Needs review" means a product counsel should look at the launch. "FYI" does not mean the launch is fine, and "skip" does not clear it. The README tells users to review the full radar, not only the flagged items, because the un-flagged items "are where you lose the ones you needed to see."